**Q: What does the data-consolidate skill do with rows that don't match up when it joins two plant exports?**

The data-consolidate skill in Anthropic's Claude for Manufacturing plugin classifies them. When two datasets are joined on a key, such as a part number or work order number, some rows find no partner, and each of these join failures is a mismatch. The skill assigns every mismatch to one of eight classes, including orphan record, format drift, leading-zero loss and date-window mismatch. It then reports each class separately, with counts and example rows. The skill's reference takes the view that an unmatched row is not a nuisance to be counted but usually a real business problem in disguise.